Six tools deal with services in the Claude marketplace plugin for managing sprites, which its listing calls hardware-isolated execution environments for arbitrary code. Their names cover create, get, list, logs, start and stop. The exact identifiers in the Sprites MCP server are `service_create`, `service_get`, `service_list`, `service_logs`, `service_start` and `service_stop`.